How long to wait before retrying a 503 on External Storage, the Admin API's customer-owned storage for Enterprise Frontier Safeguards (beta), depends on what Anthropic couldn't check. If it was your bucket, at activation or at an Amazon S3 attach, there's no `error.details.error_code`; allow a few minutes, and report repeated failures to your Anthropic account team. If it was Anthropic's approval, during register, activate, or attach, a `Retry-After` header gives the delay in seconds before you repeat the identical request, and the code is `authorization_check_unavailable`.